Even with a readable model list, a self-hosted Claude Managed Agents server on Amazon Bedrock can miss a model newer than its release and reject the agent with `model is not supported`. The reason may be an ID mismatch, which you resolve by mapping the model ID. One example of such a mismatch is a model that lacks any inference profile with an ID beginning with the server's `model_id_prefix`.